Before his billing staff rely on an AI tool, a revenue cycle director wants to know where its Medicare answers come from. He has been burned before by a spreadsheet that someone copied from an old policy PDF.

In Claude, the CMS Coverage connector connects to the CMS Coverage API v1. It pulls policy documents, contractor information, billing codes, medical necessity criteria and revision histories directly from the official repository of the Centers for Medicare & Medicaid Services (CMS), covering Medicare Part B only. That answers his question about origin: the records come from CMS itself. There is one condition to read before connecting. Data that the server returns may be governed by third-party license agreements, and by connecting to the server a user agrees to abide by any agreements that apply.